**Health Data Rules for Enterprise Frontier Safeguards**

Enterprise Frontier Safeguards (EFS) is an Anthropic program in beta. It is offered under the customer's agreement with Anthropic, examples being the Internal use only terms, the Commercial Terms of Service, and the Service Specific Terms. Several eligibility rules concern health data, and a company should check them before applying from a software vendor's link.

The first rule concerns a setting. An organization that has HIPAA readiness turned on can't get EFS.

The second concerns the data itself. On Claude Platform, accepting the terms gives EFS access only to organizations that don't process protected health information (PHI). Holding a Business Associate Agreement (BAA) with Anthropic leaves that condition unchanged.

The third concerns cloud platforms. For a company with a BAA, EFS is not currently available on Claude Models on Google Cloud (Google managed) or on Amazon Bedrock.

The fourth covers a specific combination. When a company has a BAA with Anthropic and also has Legacy Zero Data Retention (ZDR), it should use EFS in a new organization. It must not confirm that its current organization is free of PHI. That prohibition holds for both channels, the Verification Portal (Anthropic's site for applying to programs) and the account team.

| Situation | Result for EFS |
| --- | --- |
| HIPAA readiness is on | The organization can't get EFS. |
| PHI is processed on Claude Platform | Accepting the terms doesn't give access. |
| BAA, on Google-managed Claude Models or Amazon Bedrock | EFS is not currently available. |
| BAA plus Legacy ZDR | EFS belongs in a new organization. |